A customer has asked a Zoom partner's sales rep for a price proposal on a subscription. The rep wants to check its effect first, then produce it, and later find it again among the others. The Quote tag of the Zoom Commerce API supports each step, according to the Commerce reference in the partner-built Zoom plugin in the GitHub repository anthropics/knowledge-work-plugins. The paths follow `https://api.zoom.us/v2`:

```
POST /commerce/quote/preview
POST /commerce/quote
GET  /commerce/quotes
GET  /commerce/quotes/{quoteReferenceId}
```

`createQuotePreview` previews delta quote metrics and subscriptions in a quote, and `createQuote` creates a subscription quote for a Zoom Partner. For lookups, `getAllQuotes` gets all quotes for a Zoom partner, while `getQuoteDetails` gets quote details by quote reference ID. These are four of the tag's six operations; the other two are PATCH requests.